Testing ways to spend less on the Claude API is itself billed. Thirty inputs across four configurations cost about 120 times the baseline cost per task, following the estimate of inputs × configs × baseline cost per task. An effort sweep needs several trials for each configuration, and a model used as the judge is a further API expense. These runs can be approved once as a measurement budget. Production spend roughly doubles for the duration of a shadow-run on live traffic, so that one gets approved on its own.